Where does the program start, and where does it keep calling the model? Marcus, a technical lead reviewing the computer-use-best-practices project in Anthropic's claude-quickstarts repository, asks both questions before assigning the code to his team.

The start is `computer_use/__main__.py`, the command-line (CLI) entrypoint. It contains `build_tools()` and `build_system_prompt()`, so Marcus looks there to see how the tool list and system prompt get put together.

The repeated calls live in `computer_use/loop.py`, which implements the streaming sampling loop and retry. That file also holds the wiring for two features. One is the advisor, an experimental server-side tool that lets the executor model consult a more capable model. The other is compaction, the API's server-side summarization of a long conversation. Marcus reads `__main__.py` for setup and `loop.py` for turn-by-turn behavior.